Home renovation threads last for months in a contractor's planning app on Claude Fable 5.2. The team avoids beta headers, yet it keeps improving the description of its `estimate_materials` tool and wants a safe rollout routine.

Without the `inline-tools-2026-09-15` beta, no content block can alter a tool that keeps its name. Rewriting the entry in `tools[]` is no substitute: it restarts the prompt cache and invalidates the thinking blocks of earlier turns, and sending those back returns a 400 on every account on Claude Fable 5.2 (likewise Claude Opus 5.6, Claude Sonnet 5.6 and Claude Mythos 5.2, and possibly other models that run the check).

The routine is to freeze each tool's text for the conversation's lifetime. The app saves the tool list when a thread starts and resends that copy on every turn; only new threads pick up the revised text.

```python
tools = thread.saved_tools if thread.started else CURRENT_TOOLS
```